**Q: Our contracts live in Box and the team talks in Slack all day. Can Anthropic's legal plugin reach those, and where do I see what else it supports?**

A: Both are covered. The Legal Productivity Plugin, in the GitHub repository anthropics/knowledge-work-plugins, works best when it is connected to your existing tools via MCP (Model Context Protocol). Its pre-configured servers include Slack, Box, Egnyte, Atlassian and Microsoft 365. For the full list of supported categories and options, read the plugin's `CONNECTORS.md` file. Connecting tools is the third step of the plugin's quick start, after installing it and configuring your playbook of standard positions in the `legal.local.md` file.